A drafted offer from Anthropic's `human-resources` plugin contains more than the letter to the candidate. It is a Markdown document in five parts: Compensation Package, Terms, Benefits Summary, Offer Letter Text, and Notes for Hiring Manager. At the top sits the heading "Offer Letter Draft: [Role] — [Level]", with the role and level filled in. This five-part layout is the output template of the plugin's `/draft-offer` skill.